An agronomist's Python research agent keeps turning up gardening forums when she wants findings from two university extension sites. Adding the universities' names to the search wording has not kept the forums out.

The Claude Agent SDK for Python has a built-in `WebSearch` tool whose input filters by domain. Besides the `query` string, it accepts two optional lists of strings. `allowed_domains` includes only results from the listed domains, and `blocked_domains` never includes results from the listed domains.

A search limited to her two sites looks like this:

```python
{
    "query": "cover crops for clay soil",
    "allowed_domains": ["extension.example.edu", "crops.example.edu"],
}
```

When she wants a wider search that merely excludes one forum, the other list fits:

```python
{
    "query": "cover crops for clay soil",
    "blocked_domains": ["forum.example.com"],
}
```